Two developers at a newspaper disagree about outages of their prompt-approval server. One wants reporters to keep working with Claude regardless, and the other wants nothing to pass unreviewed. A third colleague suggests the shadow option as a compromise.

In Inference hooks, the Claude Enterprise feature that holds prompts and tool calls for an AI security server's allow or deny verdict, the **Mode** setting under **Failure handling** settles the question. It governs what happens while the server is unreachable or verdicts time out. **Allow the request** fails open: the request goes on to the model without inspection. **Block the request** fails closed: inference stops when no verdict can be delivered. The third option, **Shadow mode**, is a rollout tool rather than a failure policy. Under it a deny blocks nothing, even when the server is healthy.